The Inference hooks retry is a single second attempt that Anthropic makes when it cannot connect to your AI security server, the HTTPS service that returns verdicts for a Claude Enterprise organization. It comes 100ms after the failed connection attempt, and no other condition triggers it. The second attempt gets no fresh timeout: it spends what remains of the original budget. Its `webhook-id` header (the delivery's unique identifier) and its signature match the first attempt. After your server has responded, Anthropic never repeats the exchange.